CA fingerprints, printed so that an Owner can compare them with the certificate authorities (CAs) on a Claude Enterprise MCP tunnel's page, must come from all of the tunnel's installs. Stopped installs count, and so do installs that share a cluster or host. On Helm, print each with its own name and cluster context. On Docker Compose, print each from its own deployment directory. Two things to know when reading the results: an added host uses the CA of its first host, and a forward proxy's CA isn't expected to appear.